**Code with Claude Tokyo: cloud partner sessions**

Code with Claude Tokyo, Anthropic's event, placed cloud partner sessions on its agenda, each to be presented in Japanese. AWS had the workshop "AI with Claude on AWS: From code to orchestration" at 13:30–14:15. Microsoft had the workshop "Build AI agents using Claude in Microsoft Foundry" at 15:30–16:15. Google Cloud's session, "Building with Claude on Google Cloud", was set for the breakout stage at 16:05–16:35.